**An advisory team looks for a way to bring estate records into Claude**

The managing partner of a small advisory practice already has her staff using Claude for drafting, and she wonders whether it can also work with the wills, trusts and tax filings the firm keeps for its clients.

The Claude marketplace on claude.com has a listing for this under plugins: Wealth.com. According to that listing, the plugin "brings estate-planning intelligence into Claude for financial advisors and their teams." It makes clients' estate plans, tax returns and documents available inside Claude, and Wealth.com describes what comes back as instant snapshots, risk analysis and advisor-ready summaries.

To set it up, the partner opens the Wealth.com page in the marketplace and selects "Add to Claude." The plugin works within her firm's authenticated Wealth.com access.